**All the workspaces in our Enterprise Grid are paired to the same Claude organization, and Claude answers when I @-mention it in our cross-workspace channel. So it should be able to post there when I ask from a different channel, right?**

No. With Claude Tag in Slack, answering a direct mention inside a Grid-shared channel and writing to that channel from somewhere else are treated differently. Claude can't write to a channel shared across Enterprise Grid workspaces from a conversation outside that channel. The limit holds even when every workspace in the channel belongs to your one Claude organization and Claude responds to direct mentions there. When you ask from elsewhere, Claude declines in the conversation where you asked. Aim the request at a single-workspace channel instead.